On his laptop, Henrik lets Claude Code change files freely but still gets asked before most Bash commands. In a cloud session with the same-named mode selected, he notices Claude running the test suite without any prompt and wonders whether something is misconfigured.

This is expected. Accept edits (`acceptEdits`) is a permission mode, and it allows more in the cloud than on a local computer. In most Claude Code cloud sessions, Accept edits lets Claude run most shell commands and make most file edits without asking. Locally, it auto-approves file edits and common filesystem commands such as `mkdir` and `mv`, while other Bash commands outside the built-in read-only set still prompt.

Cloud sessions also honor this default from settings, so Henrik can have them begin in that mode:

```json
{
  "permissions": {
    "defaultMode": "acceptEdits"
  }
}
```